The declaration `message := anthropic.Message{}` comes before the event loop when a Claude API Go SDK program accumulates a streamed response. The variable starts empty, and every pass of the loop feeds it the current event through `Accumulate`, checking the error that comes back. The pattern stands in for `GetFinalMessage()`, a method that the Go stream returned by `client.Messages.NewStreaming` lacks.

```go
message := anthropic.Message{}
for stream.Next() {
    if err := message.Accumulate(stream.Current()); err != nil { log.Fatal(err) }
}
```